`domino-data-connectivity` is the component of the Domino Data Lab plugin for Claude that handles connecting Domino workloads to external data sources. Per the Claude marketplace listing, its coverage includes AWS S3, which is reached via the Mountpoint CSI driver. It also includes credential propagation with AWS IRSA and Azure Entra ID, as well as External Data Volumes.